Matching each model to the work it does best was the approach J.Crew's team took when it built an AI stylist for JCrew.com. Working in Claude Code, the team drew on several Claude models, from Fable (Claude Fable 5.1) to Haiku (Claude Haiku 5.5). The product that came out of this work, launched on November 12, 2026, is Style Advisor.